# Retrieving One Role with Get Compliance Role

Among the compliance endpoints of the Claude API, Get Compliance Role answers a narrow question: given an organization and one of its roles, what is that role? The request is an HTTP GET to this path:

```
GET /v1/compliance/organizations/{org_uuid}/roles/{role_id}
```

The path reads from the outside in. It first selects an organization and then selects a single role within it, so one call returns one role.

## The two path parameters

Both placeholders are path parameters, meaning values written directly into the URL, and both are strings.

- `org_uuid` is the UUID of the organization.
- `role_id` is the ID of the role to retrieve.

Although they share a type, they do not share a format. The organization is named by a UUID. The role is named by a tagged ID, an identifier that carries a readable prefix, as in `rbac_role_abc123`. A glance at the values is therefore enough to tell which one belongs in which position.

## What comes back

The response is a role object made of five fields:

| Field | Meaning |
|---|---|
| `id` | The role identifier |
| `created_at` | When the role was created |
| `description` | The role description |
| `name` | The role name |
| `updated_at` | When the role was last updated |

The `id` in the response is also a tagged ID, the same kind of identifier that the caller places in `role_id`. A caller who holds only a string like `rbac_role_abc123` and the organization UUID can use this endpoint to learn the role's name and description.